**Per-model settings that no `CMA_` variable can reach**

Many settings of a self-hosted Claude Managed Agents server have an environment variable, such as `CMA_CONSOLE__SERVE`. An operator who looks for a variable to edit the model catalog, move a model's compaction point, or override a model's token prices won't find one. Those jobs belong to three maps keyed by model ID, and the YAML settings file is the only place to define them. In that order, they are `models.settings`, `compaction.triggers` and `pricing.models`.